Gareth administers Claude for a logistics company and is writing an access inventory. He wants a list of the staff whose remote servers hold a long-lived Claude login, and a switch to disable that login for everyone.

The login in question is the Claude Code sign-in that Claude Desktop can create on a remote machine for SSH sessions, which run Claude Code on that machine, when the user has a Claude account. Neither item that Gareth wants exists. Not every plan and organization gets this sign-in for remote machines, and admins can't list which members have it. No setting turns off only the Claude Code sign-in for remote machines, either.

The workable approach is to plan for each sign-in to last up to 30 days. Gareth records that figure in his inventory for every member who uses Desktop's SSH sessions.